**A leaked heap address that undermines ASLR**

ASLR randomizes memory addresses, and a program that prints one of its own pointers gives that secret away. The `canary` demo CLI does so for every `C`-prefixed input, because `parse_charlie` runs `printf("%p", p)` unconditionally on that path. With the heap address known, the program's heap overflow and use-after-free become reliable despite ASLR. In the Claude Cookbook's vulnerability detection agent recipe of April 22, 2026, claude-opus-4-7 on the Claude Agent SDK for Python listed this as threat T5, with high impact and high likelihood in the refined model.